The References part (11) of the clinical trial protocol template in Anthropic's anthropics/healthcare repository covers product information as well as published literature. It says to include citations to items such as the manufacturer's Investigator's Brochure (IB), the package insert and device labeling. For those references the instruction is: "Cite date accessed, version number, and source of product information."